**Knowledge Work Plugins as starting points**

The anthropics/knowledge-work-plugins repository on GitHub holds Anthropic's own plugins for Claude Cowork, which are also compatible with Claude Code. Each plugin bundles skills, connectors, slash commands and sub-agents for one job function, such as sales, legal or finance. Its README calls these plugins "generic starting points" and says they "become much more useful when you customize them for how your company actually works." In that description, the published version of a plugin is a base that a company is expected to adapt.